A finance analyst at a sportswear retailer is deciding whether a sales figure shown next to an ad campaign can go into her monthly summary as money the ads actually earned. The merchant agent in Anthropic's commerce-agents repository, which a business's staff use to run the back office, has a marketing-campaigns skill with a rule for this number.

The figure is attributed revenue, and the skill tells Claude to report it as the channel's claim about what it drove. It is the channel crediting itself with sales, so Claude is to word it as that claim. The skill also tells Claude to state the caveat where it would change the conclusion. If the analyst's judgment of the campaign depends on accepting the channel's number at face value, the caveat belongs in the answer she receives.